**From copied snippets to edits in the repository**

Priya maintains a scheduling app for a small chain of physiotherapy clinics. Her routine is to copy a file into a chat window, copy the suggested change back, run the build herself, and repeat. She would like an assistant that does the work inside the project, but she worries that it might wipe something out unnoticed.

Claude Code fits her need. It is a coding agent: it reads the repository, edits files, and runs commands, so the copying back and forth is unnecessary. Priya describes the task in plain language, such as asking why a test fails and requesting a fix, and Claude Code works on the project directly. Before performing a potentially destructive action, it asks for confirmation, which gives her the chance to check that step first.